**Q: My team is going to call Claude through Google Cloud. Does Anthropic have any structured training for that, or do I have to piece it together myself?**

Claude Academy, at academy.claude.com, has a course for this setup called "Claude with Google Cloud's Vertex AI". It runs in nine sections:

1. Accessing Claude with the API
2. Prompt evaluation
3. Prompt engineering techniques
4. Tool use with Claude
5. Retrieval Augmented Generation
6. Features of Claude
7. Model Context Protocol
8. Agents and workflows
9. Final assessment

The course begins with API access, including a Vertex AI setup lesson, then moves through prompting, tools and retrieval before it reaches MCP and agents.